**Error or `drop_block` on Claude Fable 5.2: what am I really choosing between?**

You're choosing how a broken conversation shows itself. Both apply when a replayed `thinking` block no longer matches the `system` prompt, `tools` and messages that produced it, and the Claude API enforces its preserved-thinking check. The default is a 400 error: the request fails, and you can see that something edited the history. `drop_block`, which is opt-in, lets the request go on without the stale reasoning, so the loss is silent. Claude Fable 5.2 then re-creates the reasoning, possibly using more output tokens, though the dropped blocks aren't billed. Neither option repairs the edit in your harness. The Claude Fable 5.2 migration guide calls dropping a stopgap.